**Which Claude model IDs accept `display: "titles"`? Need the exact strings for an allowlist.**

Thinking titles, the streamed status lines in beta on the Messages API, work on Claude 4 and later models with either adaptive thinking or extended thinking. The supported IDs are:

- Fable: `claude-fable-5-2`, `claude-fable-5-1`, `claude-fable-5`
- Mythos: `claude-mythos-5-2`, `claude-mythos-5-1`, `claude-mythos-5`, `claude-mythos-preview`
- Opus: `claude-opus-5-6`, `claude-opus-5-5`, `claude-opus-5`, `claude-opus-4-8`, `claude-opus-4-7`, `claude-opus-4-6`, `claude-opus-4-5-20251101`
- Sonnet: `claude-sonnet-5-6`, `claude-sonnet-5-5`, `claude-sonnet-5`, `claude-sonnet-4-6`
- Haiku: `claude-haiku-5-5`, `claude-haiku-4-5-20251001`

Each request must stream and carry the `thinking-display-titles-2026-12-01` beta header. One platform exception matters for an allowlist: on Amazon Bedrock's `bedrock-runtime` endpoint, Claude 4.6 and earlier models might reject that header with a 400 error.